**Cleaning up plugins after a member leaves**

Someone who leaves a Claude Enterprise organization leaves their plugins behind. Removing the person from the organization does not remove those packages, and deleting the account later is no guarantee either, since they can remain afterward. The Plugins API continues to inventory them under the former member's `user_id`. To locate them for review and removal, use the `owner_user_id` filter, which still matches content from departed members.